**Unarchive: two ways to reactivate a Claude project**

Unarchiving makes an archived Claude project active again, and there are two routes.

- From the archived projects tab on the Projects page: locate the project, click the three dots ("...") in the upper right corner, and select "Unarchive" from the menu.
- From the project itself: navigate to the archived project, click the three dots in the upper right corner, and confirm the unarchive.